**I heard Twilio's Michael Carpenter wrote a dedicated test to stop his Claude Code system from running up API charges. True?**

Not according to Carpenter. The Twilio Director of Product said every tool, operation and decision over the next 90 days of his Feature Factory project passed through a four-tier risk model, which ranks operations from fully autonomous to never autonomous. When chaos validation later tested whether the system would recommend operations that trigger billable API activity, the tier model caught it. He said this happened because the architecture encoded the principle that operations with financial consequences require human approval, and not because someone thought to test for it specifically. He summed it up as "Trust is architectural, not accidental."